**Why an original local Cowork project left the list**

If the original local entry for a folder-based Claude Cowork project is gone from your projects list, the project may now live in your Claude account under the same name. Claude Desktop carries out this move to the account automatically. Pro, Max, and Ultra users get it in Claude Desktop, whereas Team and Enterprise users see it only after Chat and Cowork unified has been turned on for them.